An antiques auction house runs a cataloguing agent that works through an estate lot by lot, telling Claude on each call how much allowance is left. After the team added history summaries, the summary call failed with a 400 error. They removed the leftover-allowance number from that call alone, and then the next ordinary turn failed the same way.

The number is `output_config.task_budget.remaining`, part of a task budget, and the summaries come from on-demand compaction, a Messages API beta on select models (header `compact-2026-09-04`). Sending `remaining` returns a 400 error in two places: on the request that sets the `compaction` parameter, and on any request carrying the `compaction` block, the signed summary that replaces earlier messages.

The agent must omit `remaining` from both. With the SDK tool runner, leave `remaining` unset too, because the runner sends a task budget unchanged on its compaction request.